Stitch counts are where a knitting-pattern helper slips. It resizes one pattern per request on Claude Fable 5.2 through Claude Managed Agents (beta), and its developer wants fewer miscounts without paying for a second agent to grade each reply.

Three levers are recommended for an agent that handles one question at a time. First, supply the documents and tools it needs, here the original pattern and yarn gauge tables. Second, tell it in its `system` prompt to check its own work before it replies, for instance "Recount every row's stitches before answering." Third, raise effort above the model's default on the agent's model setting, `model: {"id": ..., "effort": ...}`.

That last lever has a limit on Claude Fable 5.2 and Claude Mythos 5.2: go above `high` only where a gain is measured. The developer would compare miscount rates on sample patterns before moving past `high`.